A record of the handled refund stays on the customer's HubSpot contact in a worked example from Anthropic's Small Business plugin. Once the reply has gone out through Gmail, a logged note captures three things: the problem the customer reported, the refund amount issued via PayPal together with its transaction ID, and the fact that the reply was sent by email. Its first words are "Ticket Deflector" followed by the date, matching the ticket-deflector skill whose refund-request example shows the note.